# Planning memo: where tokens go in a Claude orchestration run

**To:** anyone enabling orchestration mode in an agent built on the Claude API

**Re:** the Python SDK example, model `claude-opus-5-6`

Orchestration mode is a session switch under which substantive requests are split among parallel subagents. One request can spawn many conversations, so token usage multiplies and the mode belongs on work that justifies the cost. Four design choices determine the size of a run.

**Per-request settings.** Subagents get no discount on effort. They use the same `EFFORT` constant as the main loop, `"xhigh"`, and setting effort at the top level of a request needs no beta header. The relevant arguments are:

```python
with client.messages.stream(
    model=model,
    max_tokens=64000,
    output_config={"effort": EFFORT},
    messages=messages,
) as stream:
    response = stream.get_final_message()
```

**Number of agents.** `MAX_TOTAL_SUBTASKS` is the ceiling on prompts accepted by one fan-out, which makes it the limit on volume. `MAX_CONCURRENT` (10) governs only how many subagents are in flight together, letting a large backlog be planned without launching all of it. The PHP port is sequential and ignores that constant.

**A second wave.** Budget for more than the subtasks. After the first wave completes, verifier agents run through the same subagent code and attempt to refute every result. The orchestrator gets each original result together with its verdict and weighs the pair.

**Reruns.** A local journal file makes the fan-out idempotent. Stop a run partway, start it again, and only unfinished subtasks are computed. The saving applies between runs: duplicates within a single wave are not collapsed. Deleting the journal file means starting fresh and recomputing everything.